`ant apply` and a guarded setup script are the two ways to keep an agent ID across runs in Claude Managed Agents (beta). With the first, the agent is defined as a version-controlled file, and the `ant` CLI syncs it and records the ID in `claude-lock.json`:

```bash
ant apply
```

With the second, a script calls `agents.create()` only when no ID exists yet and persists the returned ID to a config file, an environment variable or a secrets manager. Either way, each run loads the ID and calls `sessions.create()`.